**Q: Rust. Is there a separate crate for Claude on Google's Agent Platform, the way TypeScript has its own package?**

Support comes as a feature of the `anthropic` crate. To call Claude Models on Google Cloud (Google managed) from Rust, turn on the crate's `vertex` feature, which provides `vertex::Client`. Add `tokio` alongside it with the `macros` and `rt-multi-thread` features:

```bash
cargo add anthropic --features vertex
cargo add tokio --features macros,rt-multi-thread
```

After that, `vertex::Client` is the type you use for requests. Like the other Anthropic SDK clients for this offering, it authenticates with Application Default Credentials, so you might need to run `gcloud auth application-default login`. The calling identity needs an IAM role that includes `aiplatform.endpoints.predict`.